**If I update a user profile's `metadata` with only one key, does that wipe the rest? And how do I remove a key?**

The other keys survive. When you update a Claude Platform user profile with `POST /v1/user_profiles/{id}`, `metadata` is merged one key at a time:

* A key you send overwrites the value stored under it.
* A key you send with an empty string is deleted.
* A key you omit keeps its current value.

This request body removes `trial_cohort` and leaves every other metadata key untouched:

```json
{
  "metadata": {"trial_cohort": ""}
}
```

Sending a smaller `metadata` object therefore doesn't remove anything through omission. Name each key you want gone and set it to `""`.